**`created_at` on a plugin version: Unix seconds or something else?**

It is a string in RFC 3339 date-time format, not a number of seconds. When you upload a version through Create Plugin Version (`POST /v1/organizations/plugins/{plugin_id}/versions`, part of the Claude API's Plugins API for Claude Enterprise organizations), the returned PluginVersion object includes a value like this:

```json
"created_at": "2026-03-14T09:26:53.589793Z"
```

This sample has the date, a `T` separator, the time with six fractional digits, and a trailing `Z` for UTC. Parse the field with an RFC 3339 date-time parser, and make sure it accepts fractional seconds like the ones shown.